**Our nightly export sometimes fails. Wouldn't it be more helpful for Claude for Manufacturing to just fall back on yesterday's file so I still get my morning report?**

The plugin's shared guidance, `absent-is-not-zero.md`, rules out doing that quietly. Its instruction is "Never silently reuse yesterday's file" in place of one that is missing. If last night's export did not land, the skill is told to say so at the top of its output, and the only thing allowed above that notice is a safety implication. The reason given is that a production report built on stale data is worse than no production report, because people believe it and act on it.